**Questions and answers: effort in the Claude Opus 4.8 release**

*What is Claude Opus 4.8?*
It is an Anthropic model with the ID `claude-opus-4-8`. According to Anthropic's changelog, it improves on Claude Opus 4.7 in coding, in reasoning, in agentic skills and in practical knowledge work, and it costs the same as Claude Opus 4.7.

*Where does effort come up in this release?*
It comes up in two places. Developers have an effort parameter, and people working in claude.ai or Cowork have a control for choosing how much effort Claude puts into a response.

*What value does the effort parameter take if a developer never sets it?*
For Claude Opus 4.8 the default is `high`.

*Does that default differ between Claude Code and the Messages API?*
No. Claude Opus 4.8 defaults to `high` effort on every surface, and both Claude Code and the Messages API are included.

*What did claude.ai and Cowork users get?*
Anthropic added a new control alongside Claude Opus 4.8. It lets the user decide how much effort goes into a response.

*Where is the control found?*
It sits next to the model selector in both claude.ai and Cowork.

*Is the control limited to certain plans?*
It is not. Anthropic made the effort control available on all plans.